Commuters ask a city transit assistant, built on the Claude API, when the next bus leaves, and it is meant to answer by calling a timetable tool. Its developer wants proof that her eval, the graded set of rider questions, really depends on that tool before she spends time improving it.

An ablation test gives that proof, and it has two halves. First she disables the timetable tool, reruns the eval and confirms that the score drops. Then she enables it, reruns, and reads the transcripts to confirm that the tool is actually engaging. The same test applies to anything else a score is supposed to depend on, such as a memory store or an instruction file. A score that barely moves between the two runs means the eval is not measuring the thing she plans to change.